Picking a model for requests that a customer's own Claude organization will pay for means choosing from five families. Haiku offers `claude-haiku-4-5-20251001` and `claude-haiku-5-5`. Sonnet offers `claude-sonnet-4-6`, `claude-sonnet-5`, `claude-sonnet-5-5` and `claude-sonnet-5-6`. From Opus come `claude-opus-4-5-20251101`, `claude-opus-4-6`, `claude-opus-4-7`, `claude-opus-4-8`, `claude-opus-5`, `claude-opus-5-5` and `claude-opus-5-6`. The Mythos options are `claude-mythos-preview`, `claude-mythos-5`, `claude-mythos-5-1` and `claude-mythos-5-2`, and the Fable options are `claude-fable-5`, `claude-fable-5-1` and `claude-fable-5-2`. These are the models that work with Linked billing, which is in beta on the Claude API.